Troubleshooting a corporate launcher, the program an organization names to start Claude Code, begins with three documented causes when a Code session in Claude Desktop on 3P doesn't start:

* **The launcher file or value**: the file is missing or isn't executable, or the value doesn't follow Claude Code's launcher value format.
* **The version that the launcher runs**: Claude Desktop doesn't accept it and shows a card.
* **The checks on an SSH host**: these concern the version check and a launcher that runs its own copy of Claude Code.

Other causes are possible as well.